**Q: I told `/claude-api hillclimb` to change whatever raises my eval score. Why is it still asking what's off-limits? I already said anything goes.**

An open scope and an empty off-limits list are different answers. The `/claude-api hillclimb` workflow, which repeatedly edits a Claude-powered app and re-runs its eval, accepts "whatever moves the target" as a scope. It still asks about exclusions, because almost every app has something that has to stay as it is. Typical cases are a compliance disclaimer, a tone requirement or a tool that is contractually required.

Whatever you put on that list is a hard constraint. Those parts of the prompt or code are left alone even when changing them looks as though it would help the score.